**Q: New semester, new courses. Do I have to redo the whole setup interview in the Law Student plugin?**

You don't. Law Student, a plugin in the Claude marketplace, includes a skill named `customize` that offers guided customization of the law-student study profile. Its listing says a student can change one thing without re-running the whole cold-start interview, which is the about-you interview and materials intake handled by the `cold-start-interview` skill. Current classes are among the adjustable items, along with learning style and outline preferences.